Ben wants to stop new accounts from being created for a division of his agency in Claude for Government. He plans to delete the only rule that covers its email domain, but he fears locking out the forty people already working there.

They won't be locked out. A routing rule places a person who matches its condition in an organization, and the refusal for matching no rule applies only to people who have no account yet. An existing person who no longer matches any rule keeps their current organization and can still sign in.

After Ben clicks **Remove** next to the rule and confirms, the forty staff continue as before, provided no other rule now matches them and points elsewhere. A newcomer whom no rule matches is refused. Removing a rule is consequently not a way to cut off someone who already has an account.